Organizers of charity fun runs build their sign-up pages with a generator that runs on Claude Sonnet 5. To offer choice, the developer sends the same brief several times and shows the results side by side, but they look alike. Turning up randomness is not possible: Claude Sonnet 5 does not accept `temperature`, and setting it returns a 400 error.

The recommended way to get meaningfully different design directions across runs is to have the model propose options first:

```text
Before building, propose 4 distinct visual directions tailored to this brief (each as: bg hex / accent hex / typeface, plus a one-line rationale). Ask the user to pick one, then implement only that direction.
```

This breaks the model's default visual style and puts the user in control. The organizer sees four short proposals, each with a background color, accent color, typeface and reason, and selects one.